**Q: I keep seeing two similar type names in the Claude API, `TelemetryDestinationDeliveryHealth` and `TelemetryDestinationSignalDeliveryHealth`. What's the difference, and can I treat them as live status?**

They differ in scope. `TelemetryDestinationDeliveryHealth` holds the most recent delivery results that the Claude API records for a telemetry destination, an OpenTelemetry destination registered for the organization. `TelemetryDestinationSignalDeliveryHealth` holds the most recent delivery results for one signal of that destination.

Neither should be read as live status. In both types, the values can lag behind the latest deliveries, so a delivery that has just happened may not be reflected yet.